**Q:** My helper for anthropic-sdk-rust fails in ways that the existing error types don't describe. How should I model those failures, and may the message mention the underlying cause?

**A:** The CLAUDE.md of Anthropic's Rust SDK offers two shapes for a separate family of failures: an enum that derives `thiserror::Error`, or an opaque `…Error` with `kind()`. Either one converts into the crate's `Error`, as `Other` unless a variant fits. A message may include its cause. In that case `source()` skips what the message repeats, using `error::source_after`, and `Error::downcast_ref` still finds the cause.